# Design note: placing a proxy in front of MCP servers of two eras

**Context.** A team runs Model Context Protocol (MCP) servers over the Streamable HTTP transport and plans a routing proxy. Most peers speak revision 2026-07-28, and a few still use earlier revisions.

**Traffic model for 2026-07-28.** Four flows exist, and a transport binding **MUST** deliver them:

| From | To | Message kinds |
|---|---|---|
| Client | Server | Requests, notifications |
| Server | Client | Responses, notifications |

Nothing else travels. Servers start no JSON-RPC requests, and clients send no JSON-RPC responses.

**Routing decision.** The proxy routes on HTTP headers. Streamable HTTP mirrors selected body fields into headers precisely so that an intermediary can route and inspect a request while leaving the body unparsed.

**Authority decision.** Headers are treated as copies. An MCP binding **MAY** mirror chosen body fields into envelope metadata, yet the message body keeps its status as the source of truth. When a copy and the body conflict, the design follows the rejection rules of the binding, since every binding that mirrors metadata defines how mismatches are rejected.

**Older peers.** Earlier revisions worked differently in two ways. They established a session scoped to the connection through an `initialize` handshake, and they let servers initiate JSON-RPC requests. The table above therefore doesn't describe their traffic. Clients and servers that must interoperate with them detect which era the counterpart belongs to and fall back accordingly. The mechanics of that detection are transport-specific, so this deployment uses the ones defined for Streamable HTTP. The specification's versioning rules include a compatibility matrix for implementors, which the team consults for each client and server pairing.